To track which agents are retired, a data engineer named Luis has had his team at an energy firm add "OLD" to agent names and note the retirement date in a wiki. The wiki and the names no longer agree.

Claude Managed Agents on Amazon Bedrock (beta) already records this for archived agents. Every item returned by the List Agents endpoint has an `archived_at` field. It holds the date-time when the agent was archived, and it is null if the agent is not archived:

```json
"archived_at": null
```

One field therefore gives Luis both the status and the date. Archived agents are left out of the list by default, so to see items with a date in `archived_at` he sets the `include_archived` query parameter, which defaults to false, to true:

```
GET /anthropic/v1/agents?include_archived=true
```

His report then splits the `data` array by whether `archived_at` is null.